**Review comments on a renewal script for Docker Compose hosts**

A colleague proposed running this line on all three hosts of a Claude Enterprise MCP tunnel, from each install's deployment directory, whenever the server certificate expires:

```bash
docker compose run --rm -T setup renew-cert --output=dir:/data --renew-before=720h
```

**Comment 1: the command is right, the targets are wrong.** Two of these machines are added hosts that copy their certificate from the first host. Don't renew on an added host. Run the command only on the first host, and only if its certificate also needs renewal.

**Comment 2: state the assumption.** This command is for a certificate that the setup component issues. An install where we issue the server certificate skips this procedure, and we renew that certificate ourselves.

**Comment 3: handle both normal outputs.** Success logs `certificate renewal completed successfully`. With more than 30 days left, the log says `not yet due for renewal; skipping`. The script shouldn't report the second message as an error.

**Comment 4: check for a missing directory first.** Docker can report `bind source path does not exist` when all of `data/` was lost. The data directory has to be created again before any certificate work begins.

**Comment 5: the script stops too early.** A renewed certificate isn't in use on the added hosts until it's copied to them. Add that copy as a step after renewal.

**Comment 6: version note.** If this is a research preview tunnel, the procedure applies only on release 3.0.0 or later.